Golden Hour, a warm autumnal theme in the theme-factory skill of Anthropic's anthropics/skills repository, names five kinds of work that it is best used for. They are restaurant presentations, hospitality brands, fall campaigns, cozy lifestyle content and artisan products. The list appears in the theme's file under the heading "Best Used For."